**PreToolUse hooks and other changes in Claude Code 2.0.10**

PreToolUse hooks gained the ability to modify tool inputs in Claude Code 2.0.10, released on October 8, 2025. The release also let users enable or disable MCP servers either by @mentioning them or from within `/mcp`. Bash mode received tab completion for shell commands, and pressing Ctrl-G began opening the prompt for editing in the text editor configured on the system.